**Troubleshooting: an MCP issuer registration has no clear result**

*Symptom.* An administrator asked an MCP server's authorization server to trust an identity issuer for the organization's enterprise managed authorization (auto-connect), and it is unclear whether the request took effect.

*Where to look.* Query the Compliance API activity feed for the registration activity:

```
GET /v1/compliance/activities?activity_types[]=mcp_server_managed_auth_issuer_registered
```

This activity is written whether the authorization server accepted the request, refused it or gave no clear answer.

*No activity appears.* Most attempts that ended before Claude tried to send the request are not recorded. One example is an administrator declining at the authorization server's sign-in page. Rarely, an attempt that got further also goes unrecorded.

*An activity appears.* Read `outcome` first. "success" means the authorization server accepted the issuer, and "refused" means it answered with a refusal. "unconfirmed" means no clear answer came back. The schema also lists "unspecified", but that value is never emitted.

*The outcome is "unconfirmed".* The `result_code` narrows the cause:

- "authorization_server_unavailable": the server could not be reached, did not answer in time, returned a server error, or sent an answer too long to read.
- "authorization_server_redirected": the server replied with a redirect, which is not followed.
- "authorization_server_invalid_response": the reply could not be understood.
- "internal_error": an error occurred at Anthropic, so it is not known whether the request was sent.

In each of these cases the issuer may or may not be trusted. To find out, ask the connected service behind the MCP server.

*Contacting Anthropic.* If the activity includes a `correlation_id`, quote it to Anthropic support. It is an optional, opaque identifier for that request.